**Carrying an adjusted tool set past a summary**

Midway through a task, a `claude-opus-5-5` agent changes its available tools with a `role: "system"` entry in `messages`. Later the Claude API compacts the turns containing that entry (beta header `compact-2026-09-04`), and the developer wants the adjustment to persist. Two places need the beta header `inline-tools-2026-09-15`: the request that asks for the compaction, and each subsequent request that contains the resulting block. With the header on the compaction request, the returned block stores the adjustment in a field named `tool_changes`.